`convert(...)` deserializes a raw JSON value into a class that the application defines, and in the Anthropic Java SDK it pairs with `asUnknown()` on a `JsonField`. The pair is meant for a response property whose value isn't the documented type. `asUnknown()` is called on the field, `map` applies `convert` to the value, and the outcome is an `Optional` of the custom class. `MyClass` stands for that class below.

```java
// client: AnthropicClient, params: MessageCreateParams
JsonField<String> id = client.messages().create(params)._id();

Optional<MyClass> myObject = id.asUnknown().map(value -> value.convert(MyClass.class));
```